**A cost code changed, but the activity poll didn't show it**

When a user edits a tag on a cloud session, a Claude Compliance API poll based on `updated_at` may not surface the edit. Claude Enterprise integrations should watch the Activity Feed for it. Expect only IDs of the tag keys affected, never their text or any value, and expect nothing when a session is moved into or out of a project. If the session is one that a chat continues in, look for `claude_chat_tags_updated`; otherwise the activity is `ccr_session_tags_updated`.